# Troubleshooting: Claude Code says it couldn't fetch a page

These entries cover failures of WebFetch, the Claude Code tool that looks things up on web pages, when the permission prompt isn't the obstacle.

**The domain is allowed, but the fetch fails.**
Cause: besides your permission rules, the URL has to pass the WebFetch domain safety check.
Fix: the check applies unless it is turned off with `skipWebFetchPreflight`.

**In a cloud session, Claude reports that the network blocks the domain.**
Cause: an allow rule such as `WebFetch(domain:example.com)` is not sufficient in a cloud session.
Fix: keep the rule, and also add the domain to the cloud environment's network access.

**A local development server or intranet host can't be fetched.**
Cause: WebFetch refuses `localhost`, along with every other hostname that has no dot in it.
Fix: ask Claude to reach the server with `curl` through the Bash tool.

**Claude mentions a redirect and goes no further.**
Cause: the redirect changed the host by more than adding or dropping `www.`. WebFetch then returns only the new URL, with no page content. A move from `example.com` to `example.org` triggers this, while a move from `example.com` to `www.example.com` doesn't.
Fix: ask Claude to fetch the new URL.

**The download ran out of time.**
Cause: WebFetch fails a download after five minutes.
Fix: set the `CLAUDE_CODE_WEBFETCH_DEADLINE_MS` variable to change the limit.